A finance professor is preparing a class on companies that once traded on U.S. exchanges and later left them. His worry is that a data service might cover only stocks that still trade, which would leave out half of his examples.

The Financial Datasets plugin in the Claude marketplace speaks to that concern. Its listing states that Financial Datasets gives Claude access to structured, real-time stock market data for 27,000+ active and delisted U.S. tickers. A ticker is the symbol under which a stock trades, and "delisted" tickers belong to stocks no longer listed on an exchange. Both kinds count toward the 27,000+ figure, and the coverage the listing describes is for U.S. tickers. He can add the plugin with the "Add to Claude" button at claude.com/marketplace/plugins/financial-datasets.